Marisa builds iOS apps on a Mac, and her project has a folder where she keeps copies of other teams' code. She runs Claude Code, Anthropic's agentic coding tool, with its commands confined to the sandbox. She wants those commands to be able to pull down another repository into that folder or start a fresh one there.

Claude Code 2.1.346 added a setting for this, `sandbox.allowNewRepositories`. With it on, sandboxed commands can clone git repositories or create new ones inside her project. Two limits apply. The setting was added for macOS, and it covers repositories inside the project. Marisa needs version 2.1.346 or later and has to turn `sandbox.allowNewRepositories` on before sandboxed commands get this ability.